Marisol runs a small support team that lives in Slack, and she wants an AI assistant that sits in the same channel as everyone else instead of in a separate window. Anthropic's Claude Tag is built for that arrangement. It lets a team add Claude to a Slack channel, where Claude works alongside the people already there.

Claude speaks in two circumstances. The first is an @-mention, meaning someone tags Claude directly in a message. The second is proactive: Claude responds without being tagged when it thinks it can be helpful. Marisol's colleagues can therefore call on Claude deliberately, and Claude can also join a conversation on its own. Anthropic's suggestion for getting started is to add Claude to one channel and watch what it adds to the conversations there.